Every few minutes, a computer science student switches from VS Code to a separate terminal window to ask for coding help, then switches back to see what changed in his assignment project. The back-and-forth breaks his concentration. The Claude Code extension for VS Code removes that switch, because it puts Claude Code inside the editor itself. It provides inline diffs, an integrated terminal, and file context, and it is built for people who want to work in VS Code without moving to a terminal. Local sessions in the extension use the same settings, `CLAUDE.md`, and `.mcp.json` files as the Claude Code CLI and Desktop, and third-party providers work in it too. Some features stay with the CLI: scripting and the Agent SDK are CLI-only.